**I've worked in IT for years, so I always wonder about logins and phones. What controls does Anthropic have there for the systems protecting Claude Max data?**

Anthropic names three system security measures in that area for its consumer products, such as Claude Free, Pro and Max, including Claude Code used from those accounts. First, remote access is secured and requires multi-factor authentication, meaning more than one form of proof of identity. Second, Anthropic applies strict password policies together with unique login credentials. Third, it has mobile device management policies. These sit alongside other system measures, such as security monitoring and network segmentation, in a published list that Anthropic describes as not exhaustive.